An administrator whose marketplace is allowed only by a regular-expression entry, of the `hostPattern` or `pathPattern` type, won't get its plugins' tool pre-approvals exempted from managed-only permission rules on that basis. In Claude Code v2.1.284 or later, the `allowed-tools` field is spared when some other kind of `strictKnownMarketplaces` entry matches the marketplace, or when `extraKnownMarketplaces` declares it in managed settings. Parent settings passed in by an embedding host are excluded from both routes. The setting that these rules carve an exception from is `allowManagedPermissionRulesOnly`.